A `user_actor` in List Effective Spend Limits (the Claude API endpoint `GET /v1/organizations/spend_limits/effective`, for Claude Enterprise organizations only) describes a user within the organization. Its `name` and `email_address` are null if the underlying account is unavailable or has been deleted, and `name` is additionally null if the user has no name set. The boolean `deleted` is stricter: it is true only for accounts that were deleted.